**Q: I'm drafting the ops runbook for our Claude Platform MCP tunnel. I assumed Anthropic's security guidance was only about locking things down at install time. Anything for day two?**

It goes further than install-time lockdown. Anthropic's security documentation for MCP tunnels (a research preview on Claude Platform, with access by request) covers three topics for operators: hardening, credential rotation, and breach response.

One rotation detail belongs in the runbook. On a Helm deployment without programmatic access (the mode where the chart's setup component authenticates through Workload Identity Federation), clicking **Rotate token** in the Claude Console invalidates the current tunnel token immediately. A pod that restarts with the old token cannot reconnect until you update the `mcp-tunnel-token` Secret and the rollout completes. With programmatic access, the chart handles the rotation atomically.